According to the format checklist of the earnings-analysis skill in Anthropic's earnings-reviewer plugin (anthropics/financial-services), an earnings update includes 1-3 summary tables and not comprehensive ones. Every table has clear column headers, shading on the header row and a source line at the bottom. The estimates table has one extra requirement: it shows old vs. new figures together with a change column.